**Adding a parameter to a tool in the middle of a conversation**

To give `db_query` a new `limit` input without editing `tools`, append a system message with the revised definition under the same name. It takes over from that position onward (Claude Messages API, beta header `inline-tools-2026-09-15`).

```json
{
  "type": "tool_addition",
  "tool": {
    "type": "tool_definition",
    "definition": {
      "name": "db_query",
      "description": "Run a read-only SQL query against the analytics database.",
      "input_schema": {
        "type": "object",
        "properties": { "sql": { "type": "string" }, "limit": { "type": "integer" } },
        "required": ["sql"]
      }
    }
  }
}
```

Server tools move to newer versions the same way, and a version bump is not a type change. Claiming a name held by another type of tool fails with a 400 error whose `error.details.error_code` is `tool_name_conflict`.